**Q: Hi! I'm new to all this. I'd love to type `/tally` in Claude Code and have my own code be behind it. How does a mod get a new slash command into Claude Code?**

Call `$.command.register` from a `session.start` hook. A mod is a Claude Code plugin whose JavaScript or TypeScript file registers hooks (event handlers), and `$` is the mods API that each hook receives. Inside your exported `register(on)` function, write:

```javascript
on('session.start', async ($, e, next) => {
  await $.command.register({
    name: 'tally',
    description: 'Show how many tool calls Claude has made',
  })
  return next(e)
})
```

The name `tally` adds `/tally`, and `return next(e)` lets the session start normally. To print something when the command is typed, add a `command.run` hook with the matcher `{ command: 'tally' }` that returns the text. You need Claude Code v2.1.287 or later.